`block_binding`, `prefix_mismatch_behavior` and `input_transformations` are the Claude API's beta thinking-binding names. The first is an object inside `thinking`, the second chooses how a mismatched thinking block is treated, and the third lists dropped blocks in the response. SDKs rename them by language:

| Claude API | Java, PHP | C#, Go |
| --- | --- | --- |
| `block_binding` | `blockBinding` | `BlockBinding` |
| `prefix_mismatch_behavior` | `prefixMismatchBehavior` | `PrefixMismatchBehavior` |
| `input_transformations` | `inputTransformations` | `InputTransformations` |